**Decision guide: should a failed Compliance API call be retried?**

The HTTP status of a failed Claude Compliance API request decides whether sending it again can help. Work through these cases.

**Is it a 429 Too Many Requests?** Retry it. Read `retry-after`, pause for that many seconds, and send the request again. Keep the cursor, meaning your position in paginated results, where it was before the failure.

**Is it a 500 Internal Server Error?** The status alone does not settle the question. Look at the `x-should-retry` response header first and let it determine whether to try again.

**Is it a 502, 503, 504 or 529?** These are transient, so retry with exponential backoff, lengthening the wait between attempts. Stop if `x-should-retry` is `false`. Three situations have their own handling: local sessions (those that run on users' machines) being temporarily unavailable, a delete that was not run, and security posture errors.

**Is it a 404 Not Found?** Usually there is nothing to retry. When the message names a resource, that resource was most likely deleted or never existed, and it should come off your queue. Some 404s are exceptions with a different meaning, so this rule is a default only.

**Is it a 409 Conflict?** Do not repeat it yet. The request clashes with the present state of the resource. Clear the conflict, for instance by detaching child resources, and retry afterward.

**Is it a 400 Bad Request?** An unchanged resend is the wrong response. The syntax was fine, but a parameter or header was rejected, or the Compliance API is not enabled for the organization. Correct whatever the message names before sending again.